**Quick check before I write code: is `thinking.display: "updates"` limited to Anthropic's own API, and which Claude models take it?**

It isn't limited to the first-party Claude API. The beta also covers Claude Platform on AWS, Amazon Bedrock, Vertex AI and Microsoft Foundry.

The models are Claude Fable 5, Fable 5.1, Fable 5.2, Mythos 5.1, Mythos 5.2, Opus 5.5, Opus 5.6, Sonnet 5.6 and Sonnet 5.5 (with adaptive thinking).

Every request has to carry the beta value `thinking-display-updates-2026-08-18`, passed the way your platform expects betas. Leave it off and the request fails, because `"updates"` is rejected as an unknown `display` value.